Hardware virtualization has to work before the virtual machine that Claude Desktop on third-party (3P) uses for tasks can run. Windows devices additionally need the Virtual Machine Platform optional feature, and Linux (beta) devices need certain packages and device access. All of these are verified by a standalone program called the readiness check, which also covers the macOS and Windows system requirements and the Linux CPU architecture. Confirm separately that a Linux device runs Ubuntu 22.04 or later or Debian 12 or later, because the program doesn't look at distribution or version.